**Q: I sent `subscriptions/listen` to an MCP server and my code has been waiting ages for the response. Is something stuck?**

A: Probably not, because that request isn't answered when the stream opens. In Model Context Protocol (MCP) version 2026-07-28, `subscriptions/listen` starts a long-lived stream of notifications, and its result, `SubscriptionsListenResult`, marks the end of the subscription. The server sends it only when it tears the subscription down gracefully, for example during server shutdown.

There is also a case where the result never arrives: an abrupt transport close carries no response at all. Your client should therefore process notifications without blocking on the result, read the result as "this subscription has ended gracefully", and avoid assuming that every subscription finishes with one.